Amazon Bedrock covers all five supported model families for the browser and computer use SDK toolsets, the Python and TypeScript classes that connect Claude to a browser or desktop driver. Access is through the Messages API with beta status, on 10 models:

- Opus: Claude Opus 5.5, Claude Opus 5, Claude Opus 4.8
- Sonnet: Claude Sonnet 5.5, Claude Sonnet 5
- Haiku: Claude Haiku 5.5
- Fable: Claude Fable 5.1, Claude Fable 5
- Mythos: Claude Mythos 5.1, Claude Mythos 5